An event-catering company has two backends that call Claude. The quoting service has been instrumented with the OpenTelemetry SDK for some time, while a newer menu-writing service has no monitoring at all. The lead engineer wants Claude calls visible in both and asks what each one needs installed.

OpenTelemetry tracing in the Anthropic SDK fits, since it emits a span for each request the SDK sends. Setup begins identically for both services: install or upgrade to the latest version of the Anthropic SDK.

The menu-writing service has one more install. An application that doesn't use the OpenTelemetry SDK yet adds it with a console exporter, which serves to print spans. The quoting service skips this. If both are Python services, the commands are:

```bash
# Both services
pip install --upgrade anthropic

# Only the service without the OpenTelemetry SDK
pip install opentelemetry-sdk
```